**Briefing: the Nevis connector in the Claude marketplace**

Nevis has a listing in the Claude marketplace, where it describes itself as "the AI platform for wealth management." The listing offers an MCP connector, an integration that gives Claude a set of named tools so that a user can work with Nevis from Claude.

**What it is for.** According to the listing, a user who has connected Nevis can ask Claude to do three kinds of work without leaving the conversation:

- look up the user's clients
- review and update the user's tasks
- capture notes

**Prerequisite.** The connector requires an active Nevis account.

**Size and scope.** There are 21 tools in the connector's list, and every name begins with the prefix `nevis_`. They cover five kinds of record:

| Area | Number of tools |
|---|---|
| Clients | 5 |
| Notes | 5 |
| Tasks | 5 |
| Comments | 4 |
| Users | 2 |

The first three areas match the three activities that the listing highlights. Comments and users go unmentioned in its short description and appear only in the tool list. Users form the smallest group, with just `nevis_get_current_user` and `nevis_list_users`. One is a "get" tool and the other a "list" tool, and the connector lists nothing for creating, updating or deleting a user.